**Checklist before the first Spend Limits API call**

Work through these five checks in order before writing any integration code.

1. **Confirm the organization type.** Only Claude Enterprise organizations can use the Spend Limits API. A Claude Platform (Claude Console) organization cannot.

2. **Confirm the goal.** The API covers three tasks: capping each member's spend, showing where a member's limit is inherited from, and reviewing or acting on members' requests for a higher limit. A project that needs usage and cost reports per user or per time bucket belongs on the Analytics APIs or the Usage and Cost Analytics API.

3. **Find out how the Enterprise plan is billed.** A usage-based plan needs no usage-credits setup. A seat-based plan must have usage credits turned on in claude.ai Organization settings, where the toggle reads either **Turn on usage credits** or **Enable extra usage**. If you can't switch it on, ask the primary owner, an organization owner or your Anthropic account team.

4. **Request a key with the right scopes.** Every endpoint requires an Enterprise Admin API key, which the primary owner creates in claude.ai, choosing its scopes. Tell the primary owner which HTTP methods the integration uses:

| Methods | Required scope |
| --- | --- |
| `GET` | `read:spend_limits` |
| `POST`, `DELETE` | `write:spend_limits` |

A read-only report needs the first scope. A tool that reads limits and also changes them needs both.

5. **Plan the headers.** With cURL, send two headers on each request: `x-api-key` holding the Enterprise Admin API key, and `anthropic-version`. The SDK and the `ant` CLI add `anthropic-version` themselves, so callers using them need not set it.